**`which -a claude` shows something ending in `.local/share/claude/bin/claude`. I don't remember installing that. Is it a duplicate I should delete?**

It isn't a separate installation. On macOS and Linux, a path ending in `.local/share/claude/bin/claude` is part of the Claude Code native install, which is the recommended installation to keep. The same applies on Windows: when `where.exe claude` in PowerShell lists a path ending in `.local\share\claude\bin\claude.exe`, that file belongs to the native install.

The extras worth looking for come from other install methods, such as an npm global install, a legacy local npm install in `~/.claude/local/`, Homebrew on macOS, or WinGet on Windows. Those are the ones to remove when you have multiple Claude Code installations.